When handling an escalation, the `/draft-response` skill in Anthropic's customer-support plugin has the drafted reply acknowledge both the severity and the customer's frustration. The reply takes ownership, with no deflecting or excuse-making, and provides a clear action plan with a timeline. It identifies the person accountable for resolution and offers a meeting or call if that is appropriate for the severity.